**Q: Reviewing a pull request that adds `org:admin` to our operator service account's federation rule, "so the reporting job can read usage." Approve it?**

Reject it. The `org:admin` scope isn't limited to usage data: it opens the entire Admin API. In Linked billing (part of Claude Platform OAuth, a Beta Service), the operator service account is the identity your app uses to bill customers' requests, check link status and call the unlink endpoint. Its federation rule grants `workspace:developer` by default, and `org:admin` shouldn't be added to it.

Give the reporting job a different credential for the Usage and Cost Analytics API. It needs an Admin API credential other than the operator service account, such as an Admin API key or a separate OAuth access token with `org:admin`.